A `file_id` is what a `user.define_outcome` event in Claude Managed Agents (beta) needs when its rubric of grading criteria is a file, as in `"rubric": {"type": "file", "file_id": rubric.id}`. To obtain that ID in Python, save the rubric markdown to disk and upload the path through the Files API. With `client` as an `Anthropic()` instance and `RUBRIC` as the markdown string, the call that returns it is `client.files.upload`:

```python
Path("/tmp/rubric.md").write_text(RUBRIC)
rubric = client.files.upload(file=Path("/tmp/rubric.md"))
```